**Q: I assume the Reconciliation Gaps dashboard from TRES Finance's tres-recon-gaps skill calls an API when I click a button, so I'll need to give the page a key. Right?**

No. The HTML dashboard produced by the tres-recon-gaps skill, part of the TRES Finance plugin for Claude Code, makes no HTTP requests and is a pure display interface. Its action buttons copy a prompt to your clipboard. By the skill's design, all mutations, meaning the actual changes that resolve a gap, are executed by Claude after you paste that prompt into the chat. Claude already has an authenticated MCP session, so the browser needs no credentials. Nothing is plugged or created until the copied prompt reaches the Claude chat.